A data engineer is asked again and again where a table lives, what identifies a row and how fresh the numbers are. She wants to write it down once. The domain template in the data-context-extractor skill of Anthropic's Data Analyst plugin gives every entry under Key Tables a header for these questions:

```markdown
### [TABLE_1_NAME]
**Location**: `[project.dataset.table]` or `[schema.table]`
**Description**: [What this table contains, when to use it]
**Primary Key**: [COLUMN(S)]
**Update Frequency**: [Daily/Hourly/Real-time] ([LAG] lag)
**Partitioned By**: [PARTITION_COLUMN] (if applicable)
```

Location is written in one of two forms, `project.dataset.table` or `schema.table`. The description covers both contents and when to use the table. Update frequency is daily, hourly or real-time, with the lag stated beside it. The partition column is recorded only if applicable, and she repeats the format for each further table.